**Sorting thread failures by HTTP status**

Branching on the HTTP status splits the five coded errors of Claude API message threads (beta) unevenly. Status 400 with type `invalid_request_error` covers four codes, so the status alone doesn't tell `thread_already_continued`, `thread_continue_in_flight`, `thread_fingerprint_mismatch`, and `thread_unsupported_request` apart. Status 404 with type `not_found_error` has a single code. It means that the thread can't be continued and that the whole conversation must go out again in a new create request, the kind that starts a thread. That code is `thread_not_found`.